A moving company gave its quoting agent a distance lookup, a truck-availability check, a weight estimator, and several extras. The developer wants to trim the set and has been reading a long conversation line by line, keeping tally marks on paper.

The **Tools** tab replaces the tally. It is part of the Inspector side panel in the Claude Console session viewer for Claude Managed Agents (beta). The tab lists the tools that the session's agents are configured with, along with call counts, failures, and median duration. For that session, the counts show which tools carried the work, the failures show which ones broke, and the median duration shows which ones were slow.

Select a tool to see its calls, then jump to one in the transcript to read its inputs and results. The viewer opens from `platform.claude.com/sessions` for Developers and Admins only.